Capitec made its technical backbone safe for AI before it built anything with AI. Group CIO Andrew Baker put the priority this way: "The biggest thing we didn't do is focus on asset creation. We focused on asset protection." The South African bank's earlier rebuild on AWS had already separated the systems that write data from the systems that read it, and Capitec's own engineers built the guardrails on top of that split.